An application that wants an always-current view of an agent's todo list, not a line of log output per event, has to hold state between messages. With the Python Agent SDK, the approach is to keep a dict that maps each task ID to its subject, label and status, and to print the summary again after every change. That state and the rendering method live together in an application-defined class, `TaskTracker`. It is fed by `TaskCreate` and `TaskUpdate` tool calls, which appear only in sessions that have the task-tracking tools.

```python
tracker = TaskTracker()
await tracker.track_query("Build a complete authentication system with todos")
```

Here `track_query` is the class's own method that consumes the message stream.